When a Model Context Protocol (MCP) client has to decide which protocol version to use for later requests, it should pick from the versions that the server says it supports. Under specification version 2026-07-28, the client can obtain that list by calling `server/discover`, which returns a `DiscoverResult`. A server offering only `2026-07-28` would report it as below, in the field named `supportedVersions`:

```json
"supportedVersions": ["2026-07-28"]
```